Personal Finance in Claude has read-only access to the bank and card accounts that a user connects. Anthropic stated in its beta announcement of November 5, 2026 that, because access is read-only, Personal Finance can't move, manage, or invest the user's money. Claude uses the balances and transactions in those accounts to answer the questions that the user asks.